The solstone connector, which lets Claude work from a user's solstone personal journal, has two requirements. One is the solstone journal running on a Mac, Windows or Linux computer. The other is solstone.me, a paid service that gives the journal an address Claude can reach. Users who reach their journal another way are pointed to the setup guide on support.solstone.app, which covers both approaches.